**I saved `hello_server.py` in `mcp-tunnel/`. How do I wire it into the tunnel, and does it matter that I installed manually?**

The steps are the same with or without programmatic access. For MCP tunnels on Claude Platform (research preview), append the sample MCP server to your compose file as a service:

```bash
cat >> docker-compose.yaml <<'EOF'

  hello-mcp:
    image: python:3.13-slim
    working_dir: /app
    volumes:
      - ./hello_server.py:/app/hello_server.py:ro
    command: sh -c "pip install --quiet mcp && python hello_server.py"
    restart: unless-stopped
EOF
```

Then point the proxy at it in `config/mcp-proxy.yaml`:

```yaml
routes:
  echo: http://hello-mcp:9000
```

When your own MCP servers are ready, replace the `echo` route or add their routes next to it.